`access_policies`, the Claude Office add-in's JSON list of allow/deny statements, belongs in the manifest or in the bootstrap configuration. It does not go in per-user extension attributes. The claude-for-msft-365-install plugin gives two reasons. First, Anthropic's Entra app carries eight keys as extension attrs, and `access_policies` is not one of them. Second, an attr has a 256-character cap, and an array with more than one statement soon outgrows it anyway.